**Q: We're rebuilding our MCP server around IDs like `basket_id` instead of sessions. Is there a required handle format or a set of rules we have to pass to be compliant?**

No format is required. SEP-2567 ("Sessionless MCP via Explicit State Handles", created 2026-03-11, status Final) gives its advice to server authors on state handles as non-normative guidance. A state handle is an identifier that a creation tool returns and later tools accept as an argument. It is a tool-design pattern, not a Model Context Protocol feature: there is no `handles/*` method and no handle type in the schema. You can shape handles however fits your domain. The recommendations, such as opaque values and clear expiry errors, describe where the pattern works best. SEP-2567 records the design as accepted, so check the current MCP specification for authoritative requirements.